Newer, not smaller, is sometimes the direction in which Claude API spend falls. A workload that lags one or two generations behind its tier's current model may get cheaper on that current model, frequently with effort set lower. No saving is promised, so the workload itself must confirm it. The move brings the usual migration duties too: breaking changes get resolved, prompts get audited again, and the effort sweep restarts at the new model's default. Looking at this option before trying a cheaper tier is the upgrade check.